**Why Claude Opus 5.6 prompts are retained on Bedrock**

Prompts sent to Claude Opus 5.6 on Amazon Bedrock, and the responses that come back, are retained for any account that neither Anthropic nor AWS has confirmed for zero data retention. Such an account can run the model only under a retaining mode, and `aws_review` is one example. Asking the account team is the way to learn whether zero data retention is open to you. The 30-day requirement applies because Claude Opus 5.6 is one of the Covered Models.